Pressing Enter at the prompt without pasting anything stores no token when you save Claude Enterprise MCP tunnel credentials during a domain or ID correction. The connect token and setup token commands share a bash pattern: a subshell, a prompt, silent input, a check for a non-empty value, and a pipe into a command that reads `/dev/stdin`. Here it is for a Docker Compose connect token, run from the deployment directory:

```bash
(
  sudo -v && printf 'Connect token: ' && read -rs TOKEN; echo
  [ -n "$TOKEN" ] && printf %s "$TOKEN" |
    sudo install -m 0400 -o 65532 -g 65532 /dev/stdin data/connect-token &&
    sudo ls -l data/connect-token
)
```

The silent input is `read -rs TOKEN`, and the guard is `[ -n "$TOKEN" ]`.